At a wind farm operator, the database column that stores the state of each cloud conversation with Claude is an enumerated type with five allowed values. A second column allows three product names. One unexpected value would abort the whole nightly insert.

The rows come from the Compliance API remote session list, `GET /v1/compliance/apps/sessions/remote`, which serves Claude Enterprise organizations through a Compliance Access Key with the `read:compliance_user_data` scope. Its `status` field (`pending`, `active`, `paused`, `archived`, `failed`) and its `product_surface` field (the product that created the session: `cowork_remote`, `claude_tag`, `claude_projects`, or `null`) can gain values as new statuses and product surfaces ship.

The developer changes both columns to plain text, so that an unrecognized value passes through unchanged. The loader also reads only the fields it needs and ignores any field it does not expect, instead of raising an error.